The `sched` subcommand of `cma-server` is used with no server running, which suits a database restore of self-hosted Claude Managed Agents. With `cma-server sched` you can list dynamic workflow runs and end them. Instructions for both are in the documentation inside the new release's archive. It's needed for backups from 0.20.0 or later: the server resumes each run that was open when the backup was taken, and a resumed run can repeat its actions. End the runs that must not continue.